**Is the conversation lost after compaction fails?**

*I've been telling users to start over whenever Claude Desktop on third-party (3P) shows `Your context window is full`, because I figured the session was dead. Is that right?*

No, the conversation isn't lost. The card means that compaction, which shortens the conversation by summarizing it, failed on its summary request through your LLM gateway. Once you fix the cause, the user's next message in the same session retries compaction. The Code tab also tries on its own first: before the card appears, the session runs `/compact` itself, up to two times. If one of those runs succeeds, Claude continues and the user doesn't need to do anything.